**I want at most three advisor consultations across an entire chat session. Will `max_uses: 3` do that?**

No. In the advisor tool beta on the Messages API, the integer `max_uses` applies to a single turn, so a conversation with many turns can go well past three calls. Within a turn, once the executor model reaches the cap, additional calls return this content and the executor proceeds without more advice:

```json
{"type": "advisor_tool_result_error", "error_code": "max_uses_exceeded"}
```

One exception loosens the cap further. If you resume a turn with a resumption token (Resumable Messages, also in beta), `max_uses` is counted for each request, and that turn may make more calls than the number you set. Managed Agents offers no `max_uses` option.